**Q: The Claude Console accepted my issuer and my federation rule without complaint. So my workload's tokens are guaranteed to be accepted, right?**

A successful save covers only one of two checkpoints. Anthropic enforces its Workload Identity Federation (WIF) validation rules when you create or update an issuer or rule, and again when it verifies an incoming JWT during the token exchange at `POST /v1/oauth/token`.

Your configuration has passed constraints such as the `name` pattern and the URL format. Each JWT still has to pass verification when your workload presents it: size, signing algorithm, `kid` header, required claims, and lifetime. It must also satisfy the rule's `match` block. Later edits to the issuer or rule are validated as well.